The Admin API is one of two routes for defining the federation issuer and federation rule that link Okta to the Claude API through Workload Identity Federation (WIF). The other route is the wizard in the Claude Console. Both take identical values, such as the Okta custom authorization server URL for the issuer and the service app's Client ID for the rule's match. Setup has a permission prerequisite: the person must be allowed to create service accounts, federation issuers and federation rules in the Claude Console for their Anthropic organization.